**`ancestor`, `container`, `space` and `label` in Confluence CQL**

The `ancestor` field of Confluence Query Language (CQL), set equal to a page ID, returns all descendants of that page. `container`, paired with `type = attachment`, returns the attachments on a page. `space` and `label` narrow pages to a space key and a label. The API reference in the confluence plugin of Anthropic's claude-tag-plugins repository shows each, using `12345` as the page ID and `ENG` as the space key.

```
ancestor = 12345
type = attachment AND container = 12345
type = page AND space = ENG AND label = "howto"
```